Compile-time gotchas, layout and interop are among the subjects addressed by one part of a Claude marketplace plugin for Slint GUI applications. The Slint language itself is on that list as well, along with an MCP server. These five topics make up the listed coverage of `slint`, a component that is included in Slint AI Plugins next to Slint Docs.